# Headers of the Claude Tag Detach Bundle endpoint

`anthropic-version` and `anthropic-beta` are the two headers listed for Detach Bundle, the Claude API's beta Claude Tag endpoint that detaches a Bundle from a Slack channel or workspace. Both are optional. `anthropic-version` is a string, and `anthropic-beta` is an array of AnthropicBeta values. The endpoint's example request sets them like this:

```
anthropic-version: 2026-10-21
anthropic-beta: experimental-claude-tag-2026-10-21
```